**`companyAnnouncements` and `disableMobileSimulatorTools` in Claude Desktop**

`companyAnnouncements` and `disableMobileSimulatorTools` are two settings accepted by the JSON on the **Claude Code** page of the Enterprise Admin Console, and Claude Desktop 20.24353.0 or later applies them. `companyAnnouncements` makes the Code tab display the announcement, with one exception: SSH sessions don't show it. `disableMobileSimulatorTools`, when it is `true`, means that Claude doesn't get its iOS Simulator tools.

```json
{
  "disableMobileSimulatorTools": true
}
```